Temper, Datadog's kernel, includes deterministic simulation and randomized property testing among the four layers that verify a spec. Deterministic simulation runs the actual production code path with seeded fault injection, meaning drops, delays, reordering and crashes, so a failure reproduces exactly under the same seed. Randomized property testing runs about a thousand pseudorandom action sequences and shrinks any violation it finds to a minimal counterexample.